**Q: My Claude Code skill runs our check script up front so Claude can look at the problems. The script exits 1 whenever it finds something, which is exactly when I need the skill, and that's when the skill dies. What do I do?**

Append `|| true` to the command. With the default `bash` shell, Claude Code treats a non-zero exit from an injected command (the `` !`<command>` `` syntax) as a failure and aborts the entire skill invocation. Only certain search and comparison commands get a pass for exit code 1, and a check script isn't among them.

```markdown
## Problems found
!`${CLAUDE_PROJECT_DIR}/check.sh || true`
```

Do the same for any other command you expect to exit non-zero under `bash`. `${CLAUDE_PROJECT_DIR}` makes the path resolve the same way every time.